Amara looks after developer tooling for a small studio and has written several skills for Claude Code, each with instructions in a `SKILL.md` file. A colleague asks whether Claude still knows which skills exist once a long conversation has been boiled down to a summary.

The answer depends on the Claude Code version. Skill descriptions load into the context window at the start of a session. Compaction, whether run with `/compact` or triggered automatically, summarizes the conversation history to fit that window. After compaction, Claude Code rebuilds the skill descriptions from the current skills and reloads them. This behavior requires Claude Code v2.1.304 or later.

Amara therefore makes sure her teammates run v2.1.304 or later before telling them to rely on it. Bodies of skills that were invoked are handled separately: they are added back up to token limits.